Tomasz is the finance director at a regional car dealership group. His marketing coordinator wants to connect the company's ad accounts to Claude, and Tomasz has one worry: could an AI tool alter a campaign without anyone signing off?

The coordinator's choice is Supermetrics Ads & Marketing Analytics, a plugin in the Claude marketplace. Its listing addresses the question in one line: "Read-only analysis; changes need your OK." By the listing's account, the analysis reads data without modifying it, and a change has to wait for the user's approval.

This matters because the same listing also offers campaign management and social media scheduling and posting, which go beyond reporting. Some individual skills carry their own labels: ad-fatigue and budget-pacing are marked "Analysis only," and portfolio-analyst is described as a read-only health sweep.